**Example request body for creating a Zoom webinar**

The create-webinar example in the REST API reference of the partner-built Zoom plugin (anthropics/knowledge-work-plugins) is a JSON body for `POST /users/{userId}/webinars`. It has the top-level fields `topic`, `type`, `start_time` and `duration`, plus a `settings` object containing `host_video`, `panelists_video` and `registration_type`. The `start_time` field is a timestamp. All of the values shown are sample data.

```json
{
  "topic": "My Webinar",
  "type": 5,
  "start_time": "2024-01-15T10:00:00Z",
  "duration": 60,
  "settings": {
    "host_video": true,
    "panelists_video": true,
    "registration_type": 1
  }
}
```